Update semantics for `POST /v1/agents/{id}` in Claude Managed Agents start from one rule: a field missing from the request keeps its stored value. Among the scalar fields, a supplied `model`, `system`, `name` or `description` takes the place of the old value. Clearing is narrower. Sending `null` works for `system` (the system prompt) and for `description`, but `model` and `name` cannot be cleared.

```json
{"name": "research-agent", "description": null}
```

This renames the agent, clears its description and preserves everything else.